An escape-room venue's agent can reset a room or unlock a hint through the venue's control software. The developer started generating her own reference numbers to match replies with requests.

No home-made numbering is needed in Claude Managed Agents. A request to run a custom tool (a function the client executes) arrives as an `agent.custom_tool_use` event, and that event's `id` is the link. It is a session event ID that looks like `sevt_abc123`. The same value goes under a different field name depending on the reply, as these two TypeScript event objects show:

```typescript
// approving or denying a call marked "ask"
const confirmation = { type: "user.tool_confirmation", tool_use_id: event.id, result: "allow" };

// returning the tool's output
const result = {
  type: "user.custom_tool_result",
  custom_tool_use_id: event.id,
  content: [{ type: "text", text: "Room 2 reset." }],
};
```

Confirmations use `tool_use_id`, while results use `custom_tool_use_id`.